A developer at a publishing house creates a session and then makes separate calls to deliver the style brief and the first task. She would like the session to have both from the start, in the right sequence.

The `initial_events` parameter of the beta Create Session endpoint for Claude Managed Agents on Amazon Bedrock does this. It accepts up to 50 events, processes them in order, and supports only `user.message` events. Null counts as absent. Each event's `content` is an array of `text`, `image` or `document` blocks.

```json
{
  "agent": "<agent ID>",
  "environment_id": "<sandbox ARN>",
  "initial_events": [
    {"type": "user.message", "content": [{"type": "text", "text": "Use British spelling."}]},
    {"type": "user.message", "content": [{"type": "text", "text": "Draft a blurb for the spring catalogue."}]}
  ]
}
```